The owner of an AWS account with Amazon Bedrock access agrees to let a Claude apps gateway in another account use a role of hers. She has to decide whom the role trusts.

For an upstream with `assume_role` (Claude Code v2.1.281 or later), the role's trust policy names the gateway's own principal, such as its IRSA or ECS task role:

```json
{
  "Version": "2012-10-17",
  "Statement": [{
    "Effect": "Allow",
    "Principal": { "AWS": "arn:aws:iam::111111111111:role/claude-gateway" },
    "Action": "sts:AssumeRole",
    "Condition": { "StringEquals": { "sts:ExternalId": "your-external-id" } }
  }]
}
```

She drops the `Condition` if the gateway sets no `external_id`. On the other side, the gateway's principal needs `sts:AssumeRole` on her role and no Bedrock permission of its own.